**Q: Am I right that datapack-builder puts the company name and date in the filename?**

Yes. The datapack-builder skill in Anthropic's investment-banking plugin saves the finished Excel workbook with this pattern:

```
CompanyName_DataPack_YYYY-MM-DD.xlsx
```

The filename is also one item in the skill's documentation and assumptions checks, Step 5.5. That step additionally requires a documented rationale for every normalization adjustment, meaning each change made to reported figures, such as an EBITDA add-back. Source citations must be included as document page numbers, URLs or data source references, and assumptions must be clearly stated and reasonable.